**Our support team queries the same product manuals all day. Does an agent have to work through the raw manuals for every question?**

It doesn't have to. The knowledge wiki quickstart for Claude Managed Agents (beta) shows a pattern in two stages. First, the document corpus is distilled a single time into a knowledge wiki. After that, repeated questions are answered from the wiki, at a fraction of the cost. A set of manuals that receives question after question is the sort of workload it targets. The code is on GitHub in `anthropics/claude-quickstarts`, in the `managed-agents/knowledge-wiki` folder.